"You" (or "Your") is a defined term in section 1 of the Individual Contributor License Agreement v2.2 for Anthropic's k12-teacher-skills project. It means the copyright owner, or a legal entity authorized by the copyright owner, that is making the agreement with Anthropic. For legal entities, the definition groups related organizations: the entity making a Contribution and all others that control it, are controlled by it, or are under common control with it are considered a single Contributor.